**Do I need a separate handler for each advisor model?**

*We let customers pick among several advisor models for the Claude API advisor tool (beta). Will each one send back its own kind of block?*

No. Every advisor (the `model` inside the tool definition) answers with a block of type `advisor_tool_result`, so the block type tells you nothing about the payload. The differences sit one level down, in `content`, a discriminated union with three members:

- `advisor_result`, with `text` and `stop_reason`
- `advisor_redacted_result`, with `encrypted_content` and `stop_reason`
- `advisor_tool_result_error`, with `error_code`

One Python handler covers all advisors:

```python
for block in response.content:
    if block.type == "advisor_tool_result":
        payload = block.content
        if payload.type == "advisor_result":
            print(payload.text)
        elif payload.type == "advisor_redacted_result":
            print("encrypted advice")
        elif payload.type == "advisor_tool_result_error":
            print(payload.error_code)
```